Keeping rebuilt images current falls to you once you add a forward proxy's certificate authority (CA) to the MCP tunnel images for Claude Enterprise. The work begins with verifying Anthropic's published images, whose digests you keep for the build. Next you save the CA certificate and write a Dockerfile. You then build and push, and you finish by pinning your own digests. The results are your builds of `tunnel-gateway`, `tunnel-client`, or both, depending on your inspection choice.